**Q: What does `customer_storage_refusal_unattributed` mean? It came back with a 400 when I tried to read a flagged message via the Safety Cases API.**

That value of `error.details.error_code` means either your customer-managed key or your bucket refused the read. Anthropic can't tell which one did, so inspect both.

It is one of three codes to look for when a message read (a request to read a flagged message) returns 400. The other two name the culprit:

- `cmek_key_disabled`: the refusal came from your customer-managed key.
- `storage_bucket_unreadable`: the refusal came from your bucket.

Whichever code you get, correct the cause and send the read again. If the 400 persists after that, contact your Anthropic account team.